# Deciding Whether to Request Access Transparency, and How to Ask

Anthropic offers Access Transparency on request to eligible organizations. Once it is in place, an event is recorded each time Anthropic personnel read the organization's retained Claude Messages API or Claude Code content. The questions below follow the terms that Anthropic gives in its claude.com changelog entry announcing the feature.

**1. Which platform does the organization use?** Anthropic names two: the Claude API and Claude Platform on AWS. The changelog entry also lists the feature under the API account type.

**2. Is the organization eligible?** Using one of those platforms is only part of the condition, because Anthropic makes the feature available to eligible customers on them. The announcement does not spell out the eligibility criteria.

**3. Does the content in question fall within scope?** The feature records reads of retained Messages API content and retained Claude Code content. Those are the two content types that Anthropic names.

**4. Is human access what the organization wants to see?** Access Transparency covers access by people at Anthropic. Automated processing is outside what it records.

**How to ask.** The route to the feature runs through the organization's Anthropic account representative, who can set up a request. For anyone looking up the announcement, Anthropic's changelog files it under the Security and Legal departments, with the title "Access Transparency is now available."